Dynamic filtering is a capability of the Claude API's web fetch tool in which Claude writes and runs code to filter fetched content before that content is loaded into context. It exists because full webpages and PDFs consume tokens quickly, especially when only part of a large document matters. Choosing tool version `web_fetch_20260209` or any later one enables it, with Claude 4.6 and later models and Claude Mythos Preview. Microsoft Foundry deployments hosted on Azure don't support it.

```json
{"type": "web_fetch_20260318", "name": "web_fetch"}
```